**Routing incoming Zoom Video SDK commands to application logic on Linux**

A Linux bot that exchanges custom messages over the Zoom Video SDK command channel needs one place where received commands are processed. The Zoom plugin in anthropics/knowledge-work-plugins wires this up at construction time: a helper object is built with `new CommandHandler(sdk)`, and a lambda registered through `SetMessageHandler` hands the sending user and the command text to a private method named `HandleCommand`. The class doing this is `BotDelegate`, a subclass of `IZoomVideoSDKDelegate`.

```cpp
class BotDelegate : public IZoomVideoSDKDelegate {
private:
    CommandHandler* m_cmdHandler;

public:
    BotDelegate(IZoomVideoSDK* sdk) {
        m_cmdHandler = new CommandHandler(sdk);

        m_cmdHandler->SetMessageHandler([this](IZoomVideoSDKUser* sender,
                                                const std::string& cmd) {
            HandleCommand(sender, cmd);
        });
    }
```